**I picked "Cloud vendor profile" for Claude Platform on AWS in Claude Desktop on 3P. What's left, and how do I get this onto the rest of the team's laptops?**

Fill in the connection fields: **Workspace region**, **Workspace ID** and **AWS profile name**. Add at least one model under **Models**, such as `claude-sonnet-5-5`, because with an AWS profile you list the models yourself. Click **Test connection**, and once the test passes, click **Apply Changes** and then **Save & Restart**.

For the other laptops, reopen the configuration window at **Developer > Configure Third-Party Inference…**, click **Export**, and deploy the exported file with MDM. Each of those devices needs the named AWS profile prepared on it and Claude Desktop 19.9903.0 or later.